A status conference is coming up in a criminal defense clinic's case, and the student handling it is short on time. He asks a classmate whether the AI tool that writes the report can also submit it to the clerk for him.

The answer is no. In Anthropic's claude-for-legal repository, the legal-clinic plugin's `status` skill states that it does not file anything with a court. The work is split into three steps: the skill drafts the document, the supervising professor reviews it, and filing follows the clinic's procedure.

His part begins with `/legal-clinic:status court`, which produces a formal status report draft. That draft carries a `[VERIFY]` note for caption format, local status report requirements and service requirements under the court's current rules. He then takes it to the professor, and the clinic's own filing procedure governs what happens after review.